**If reviewers rule message by message in `verdicts`, the top-level `determination` is redundant and I can drop it. Right?**

It's still required. In a Safety Case response file for Enterprise Frontier Safeguards (beta), the top-level `determination` is your finding on the case as a whole. `verdicts` is an optional addition for messages that you judge separately, and it may cover only some of them:

```json
"determination": "violation",
"policy_categories": ["cyber"],
"verdicts": [
  {
    "item_id": "msg_01XFDUDYJgAACzvnptvVoYEL",
    "determination": "violation",
    "policy_category": "cyber"
  }
]
```

Each entry carries an `item_id` and a `determination`; with `violation`, `policy_category` is optional. Three mistakes invalidate the file: setting `verdicts` to `null`, using the same `item_id` twice, and naming an `item_id` that the Safety Case doesn't contain.